An e-commerce team wraps all its HTTP calls in one helper that resends anything that times out or hits a server error. A developer is about to reuse it for plugin publishing.

With the Plugins API for Claude Enterprise organizations, the helper must distinguish requests. After a `500`, a `503`, or a lost response, these are safe to repeat:

* Reads
* Marketplace validations
* Changing the served version, the one members get
* Setting an installation setting, which controls who can use a plugin
* Setting a marketplace default

An upload is different, because it might have been stored even though no success response arrived. The helper should exclude uploads from automatic resending, so that the developer can follow Anthropic's troubleshooting guidance for failed uploads first.

A `500` is an internal error. A `503` is usually a temporary failure, so safe-to-repeat requests can be retried with backoff, up to a limit that the team picks itself.